**Q: I found a type called `AgentInfo` in the TypeScript Agent SDK. Does it describe my whole app, or something smaller?**

Something smaller. In `@anthropic-ai/claude-agent-sdk`, `AgentInfo` describes one available subagent, meaning an agent that can be invoked via the Agent tool. It has three fields:

```typescript
type AgentInfo = {
  name: string;
  description: string;
  model?: string;
};
```

`name` is the agent type identifier, with values such as `"Explore"` or `"general-purpose"`. `description` is text that explains when to use that agent. Those two fields are required. `model` is optional and tells you which model the subagent uses. If you want to show a list of subagents to your users, `name` identifies each one and `description` explains its purpose.